`headersHelper`, in a Claude Desktop on 3P `managedMcpServers` entry, is the absolute path to an executable that prints a JSON object of HTTP headers on stdout. The app merges that output over the entry's static `headers`, and the helper's value wins wherever both define the same header.

```json
"headers": { "X-Tenant": "static" },
"headersHelper": "/usr/local/bin/mcp-headers"
```

If this script prints `{"X-Tenant": "dynamic"}`, the MCP server receives `dynamic`.